# Troubleshooting Claude Desktop Code sessions after the October 2026 updates

**An SSH session through a jump host is refused (third-party deployments, v3.1623.0).**
Version 3.1623.0 (2026-10-20) made a breaking change to `sshHostAllowlist` (beta), the list of permitted SSH hosts. It began covering jump hosts, the intermediate machines that a connection passes through. Each `ProxyJump` host must be listed by its `HostName`, and so must the host in a `ProxyCommand` written `ssh -W %h:%p host`. Read the error, which names the host to add, and have an administrator add it.

**Work continues after pressing Stop (third-party deployments, v3.1623.0).**
This is expected in Code tab sessions. The release changed subagents to run in the background even when Claude asks for the foreground, so Stop leaves them running. A running subagent may be a fork of the conversation, which Claude became able to start in the same release.

**A Git hook did not fire during a branch switch or "Continue in cloud" (v2.42304.0).**
Version 2.42304.0 (2026-10-15) stopped running repository Git hooks for the Git operations that the app performs for you: the commit and stash around a branch switch, the in-folder branch switch, and the push behind "Continue in cloud". For a repository that uses Git LFS, push the LFS objects from a terminal before continuing in the cloud.

**A Windows certificate rule no longer matches `claude.exe` (v2.42304.0).**
The same release changed the certificate that signs the bundled Claude Code helper, `claude.exe`. It moved to the renewed certificate that the app and its installer have used since v2.37337.1. Any rule that holds the certificate itself, such as a Microsoft Defender certificate indicator, needs the new certificate added beside the old one.